An IT support technician in Chicago gets a ticket from a colleague, Ravi, who uses Claude for Android in the work profile on his phone. Ravi has a Pro plan and Android 14, and asks Claude to summarize his workouts for the past 30 days, but no data appears. The technician has already spent a while hunting through permission screens.

The work profile can be the reason. Claude for Android gets workouts, sleep, vitals and other health data through Health Connect, Android's platform for health and fitness data, and Health Connect isn't supported when using work profiles on Android devices. Meeting the other requirements of this beta feature (a Pro, Max, or Ultra plan, a US location, and Android 14 or later) doesn't remove that limit. The technician tells Ravi that the missing data is consistent with his use of a work profile.